**Q: A colleague swears one of our Claude Tag domain entries is "requires approval", yet the API says its action is `block`. Who's right?**

You both may be. In the Claude Tag API (beta, Claude Enterprise organizations only), a domain entry that requires approval appears as a block entry, and it refuses requests as a block entry does. An approval requirement is a setting the API can't set, so the entry also has `read_only` set to `true`.

The response can't settle the question. No field tells an approval entry apart from other read-only block entries, so a block action with `read_only: true` is consistent with your colleague's claim without proving it. Because the entry is read-only, trying to update or delete it through the API returns `400` with `domain_read_only`.